**`curl` against the Voyage AI embeddings URL**

`curl` can request Voyage AI embeddings (numeric vectors that represent text) directly from the Atlas Embedding and Reranking API:

```bash
curl https://ai.mongodb.com/v1/embeddings \
  -H "Content-Type: application/json" \
  -H "Authorization: Bearer $VOYAGE_API_KEY" \
  -d '{
    "input": ["Sample text 1", "Sample text 2"],
    "model": "voyage-4",
    "input_type": "document"
  }'
```

The `Authorization` header carries a MongoDB Atlas model API key as a bearer token, read here from the `VOYAGE_API_KEY` environment variable. The JSON body lists the texts, names `voyage-4` as the model and marks the texts as documents. Keys scoped to a geography use that geography's endpoint in place of `ai.mongodb.com`.